**All I want is to test our OpenTelemetry destination through the Admin API. Surely a test isn't a sensitive request?**

Testing is on the list. In a Claude Console organization, these OpenTelemetry destination requests affect how the organization is protected or monitored, which makes them *sensitive actions* to send with an `org:admin` access token. Paths start after `/v1/organizations`:

```
POST   /telemetry_destinations
POST   /telemetry_destinations/{destination_id}
DELETE /telemetry_destinations/{destination_id}
POST   /telemetry_destinations/{destination_id}/workspaces/{workspace_id}
DELETE /telemetry_destinations/{destination_id}/workspaces/{workspace_id}
POST   /telemetry_destinations/{destination_id}/test
```

The first three add, change, and delete a destination. The next two add a workspace to a destination and remove one from it. The last runs the test you're after.